**Two failure conditions of the prefix check**

The prefix check, run on requests that return thinking blocks to Claude models with preserved thinking such as Claude Fable 5.1, has two failure conditions. One concerns the surrounding content: `system`, `tools`, or an earlier message differs from what it was when Claude produced a block. The other concerns the blocks themselves: a thinking block located between other thinking blocks is missing from the request or appears in a different position. Either condition is enough to fail the check.